Every phishing report that reaches a threat-intelligence team has to become a structured entry, so the developer made the model call the entry-saving function on each request. After an upgrade, those requests fail.

The cause is forced tool choice, meaning `tool_choice` set to `any` or `tool`. Claude Opus 5 accepts both values. Claude Fable 5.2 rejects both with a 400 error, and the same change applies to Claude Mythos 5.2.

For a move to Claude Mythos 5.2, set `tool_choice` to `auto`, add an explicit instruction to call the tool, and mark the tools `strict: true`. JSON outputs are the alternative.

One exception matters: in an organization with customer-managed encryption keys, neither strict tool use nor JSON outputs is available for Claude Mythos 5.2. There, the developer keeps `auto` and the instruction, and the application's own code validates the tool input.